`/fork` in Claude Code, run from a session that moved into its linked worktree after it started, places the background copy back where the session was before the move. Unless it edits in place, the copy makes code changes in a worktree of its own there. When your worktree is checked out on a branch, a copy whose task builds on your work is told to base its new branch on yours, since your branch stays checked out in your worktree. The confirmation ends with `runs in the origin tree`. Agent view, which lists the copy, is in research preview.